Consider a serving error that leaves case 12 of a Claude eval with nothing to grade, and a runner that logs it among the scored rows regardless. The slot for that case and repetition is now taken, resume is blocked, and an infrastructure fault counts against the model. All three problems come from writing an unscorable attempt into `results.jsonl`. Routing it to the sidecar file `errors.jsonl` keeps the `(case, rep)` slot free.